The `ncr-writeup` skill in Anthropic's Claude for Manufacturing plugin produces a structured record for each nonconformance report (NCR). Every containment entry in it carries a number, because the contract `shared/contracts/ncr.md` requires `qty` and `uom`. Claude is told to write a location that has not been checked as follows, and never as `null`:

```
qty: 0
uom: <the part's unit>
checked: false
```

Should "unknown" ever need to be representable in the payload itself, the skill calls that a contract change to raise with the contract's owner, not a null emitted quietly.